A team that wants automated review passes to enforce its written policies needs skills in place before Claude begins reviewing pull requests; skills are a prerequisite under that condition. The team must also have subagents defined, a current `CLAUDE.md`, and the Claude integration (managed Code Review or claude-code-action) installed on the repository. On the repository side, branch protection has to demand a code owner's approval. Together these form the starting checklist for the PR review loop in the AI-native SDLC playbook.